First comes the decision itself, then the choices available, and finally what happens if the choice is changed later. This three-step sequence repeats in each lesson that deals with a Claude Enterprise rollout decision, under the labels "your decision," "the choices you can make," and "if you change this later." The pattern belongs to "Deploying Claude Enterprise with Confidence" on Claude Academy.